**Pointing a Ruby session at an existing agent, with or without a version**

Claude Managed Agents agents are versioned, and a session reference in Ruby can either state the version or give only the ID. The short way is `agent: agent.id`. To include the version too, pass a hash with three keys:

```ruby
session = client.beta.sessions.create(
  agent: {type: "agent", id: agent.id, version: agent.version},
  environment_id: environment.id,
  title: "Quickstart session"
)
```

This second shape is known as the typed hash form. Both shapes go in the `agent:` argument of `client.beta.sessions.create`, using an agent returned earlier by `client.beta.agents.create`.